A research librarian is helping to plan an agent that assembles literature reviews over many sessions. She worries that an agent allowed to keep notes will either hoard trivia or miss what matters, and she asks whether anyone has observed how good such notes are.

Anthropic addressed this when it announced memory for Claude Managed Agents in public beta. That memory is filesystem-based: it mounts directly onto a filesystem, and memories are stored as files. Anthropic reported that, with this design, its latest models at the time of the announcement saved more comprehensive, well-organized memories and were more discerning about what to remember for a given task. The claim is Anthropic's own and concerns those latest models. The librarian's team could check the notes for themselves, because developers can export the memory files and manage them via the API.